An administrator who wants no network folders attached on Windows, for instance to rule out the file loss that can occur in folders kept offline by Windows Offline Files, can enforce this centrally in Claude Desktop on third-party (3P). The method is to list only local folders in the managed configuration's `allowedWorkspaceFolders` setting. An entry can be an object with a `path` field, as in this value, which assumes that `~` (the home directory) is on the local disk:

```json
[{"path": "~/Claude"}]
```